**Q: We use Agent SDK hook callbacks to gate actions in Claude Code. If a callback itself fails, I've assumed the action it guards never runs. Correct?**

A: That isn't safe to assume, because blocking on failure is something you set. Claude Code 2.1.317 added this setting for Agent SDK hook callbacks:

```
onFailure: "block"
```

With `onFailure: "block"`, a callback that fails blocks the action instead of letting it run. If your callback is meant to act as a gate, this is the setting that keeps a failure in the callback from letting the action through.